While writing a Dockerfile for a recipe-recommendation backend, a developer finds two Anthropic files with the same name on his machine and wonders which one he can check into Git.

An Anthropic profile, a named configuration read by the SDK and the `ant` CLI, uses two files in the configuration directory (`<config_dir>`):

| Path | Contents | Sensitivity |
| --- | --- | --- |
| `<config_dir>/configs/<profile>.json` | `version`, the `authentication` block, `organization_id`, `workspace_id`, `base_url` | Non-secret |
| `<config_dir>/credentials/<profile>.json` | `version`, the cached `access_token`, `expires_at`, and `refresh_token` for interactive sign-in | Secret |

The file under `configs/` is safe to commit or build into an image, so that is the one he copies. The file under `credentials/` holds tokens and is secret, so he leaves it out of both the repository and the image. The SDK writes that credentials file with mode `0600`.